**I'm fairly new to all this and just connected my first MCP server to Claude.ai. Someone mentioned that connecting was supposed to have become quicker. What actually changed to speed it up?**

Claude.ai now makes fewer round-trips while it sets up a session with an MCP (Model Context Protocol) server, according to a draft announcement in the anthropics/claude-ai-mcp repository on GitHub. A round-trip is one request sent out and its reply coming back. The draft, "Reduced MCP session initialization overhead", says that the result is faster connection times for MCP servers. The speedup it describes concerns session setup, the stage when the connection is established, and it offers no timing measurements. Its status line reads "Draft - needs comms review".